A backend route that calls Claude and feeds the reply to a web front end as it is generated can skip inventing its own framing or message protocol. The Claude TypeScript SDK converts its message stream into a response body with `toReadableStream()`, and the route hands that to `new Response(...)`. Before choosing this, decide whether the audience may see Claude's thinking and tool calls, because they are forwarded with everything else. When they should stay hidden, the server should transmit just the text.

```typescript
// stream comes from client.messages.stream({...}) on the server
return new Response(stream.toReadableStream());
```